How a team estimates work and tracks its tickets counts as a team convention, and such conventions are part of the context gathered to customize a plugin. Engineering process docs are the material to look for, and the suggested queries are "workflow" OR "ticket status" and "story points" OR "estimation". These patterns are from "Knowledge MCP Search Strategies", a reference of the cowork-plugin-customizer skill in Anthropic's knowledge-work-plugins repository.